An explicit `workflows` entry is the recommended practice for every Claude Managed Agents (beta) agent of the `multiagent_20261001` type. The field governs dynamic workflows, the feature that lets an agent start workflow runs. Its default is enabled, which applies when the agent is created or switched to this type with the field missing or `null`. A configuration that wants workflows on would thus work without the entry, and the guidance is still to write it out rather than depend on that default.